**Claude scored my options and recommended one. Is the top score my answer?**

*I have the weighted table, and one option clearly won. I figure I'm done, right?*

Not yet. That table of criteria, weights and scores is a decision model, and it rests on assumptions. Claude Academy's AI Fluency for Scientists (beta) course has you bring them into view by sending a follow-up in the same chat:

```
Prepare a short briefing to help me make this decision. Include the assumptions your model relies on, and the circumstances that, if true, would undermine those assumptions.
```

The briefing should say what the assumptions are and what would make them wrong. Both the model and the briefing inform the choice, and you are the one who makes it.